**Interview Prompts With Model Answers: Sessions in Claude Managed Agents**

**Prompt: "Describe what a session is made from."**
A strong answer names three inputs for starting one at `/v1/sessions`: the ID of an agent that was created beforehand, an environment (the template used for container provisioning), and initial instructions. It adds that the session is stateful and produces an event stream. A weak answer forgets that the agent must already exist.

**Prompt: "You want to trial a shorter system prompt on a single run. What do you change?"**
The session. Although `model`, `system` and `tools` are set on the agent object, a session can override them. The candidate should state the limit without being asked: the override applies to that one session only.

**Prompt: "What is a vault ID, and which object does it belong to?"**
It is a reference to MCP credentials, and it belongs to the session, together with the session's resources and its conversation. Listen for the word "reference." Candidates sometimes place it on the agent because MCP servers are defined there.

**Prompt: "Your monitor shows `rescheduling`. Has the session failed?"**
It has not ended. That status follows a retryable error and means the session is ready for the orchestration system to pick up. The next step in the lifecycle is `running`, where the agent is actively working. A good candidate contrasts this with an unrecoverable error, which ends the session in `terminated`, and mentions that errors themselves show up as `session.error` events in the stream.